# How to introduce `deploymentMode` while a Claude Desktop fleet is still updating

`deploymentMode` pins a device to third-party inference (`3p`) or to standard Claude Desktop with claude.ai sign-in (`1p`). Versions before 4.16336.0 read an older key, `disableDeploymentModeChooser`, instead. Later versions still read the older key, so an existing profile works as before. On a device without a bootstrap server, `disableDeploymentModeChooser` set to `true` in a managed source does what `3p` does, unless `deploymentMode` is `1p`.

While some devices are below 4.16336.0, follow these steps.

1. **Pair the keys.** If the profile gains `3p`, or gains `1p` and sets nothing to connect to, also set `disableDeploymentModeChooser` to `true`. Keep it until every device has updated.
2. **Inspect the exported file.** When a profile exported from the in-app configuration window doesn't set `disableDeploymentModeChooser` to `true`, add the key to the file.
3. **Cover devices that use a bootstrap server.** The server's response replaces the profile's `disableDeploymentModeChooser`, so set that key in the response as well. To restrict such a device on 4.16336.0 or later, set `deploymentMode` to `3p` in the profile.
4. **Update Linux devices first.** An earlier version treats `deploymentMode` in `/etc/claude-desktop/managed-settings.json` as a key that it doesn't recognize. Add it to each device's file only after that device has updated.
5. **Push plugins, if you distribute any.** Organization plugins are optional. Send the plugin bundles to the org-plugins directory on each device alongside the configuration profile, and Claude Desktop picks them up at its next launch.